# Troubleshooting: a `role: "system"` message on Bedrock or Microsoft Foundry

**Situation.** Your application appends a mid-conversation system message to a Claude conversation. This is a `{"role": "system"}` entry inside `messages` that adds an operator instruction partway through, without editing the top-level `system` field. You need to know whether your deployment on Amazon Bedrock (bedrock-runtime) or Microsoft Foundry supports it.

**Check 1: which bedrock-runtime operation are you calling?** If the code uses Converse, the feature is not available on that path. InvokeModel is the only way to send mid-conversation system messages on bedrock-runtime, so the call has to move there.

**Check 2: is it Claude Mythos 5 on bedrock-runtime?** Switching to InvokeModel is not enough for that model, because it is not on the supported list. The Mythos versions that are supported are Claude Mythos 5.2 and 5.1. The rest of the InvokeModel list is Claude Fable 5.2, 5.1 and 5; Claude Opus 5.6, 5.5, 5 and 4.8; Claude Sonnet 5.6 and 5.5; and Claude Haiku 5.5.

**Check 3: who hosts your Microsoft Foundry deployment?** Foundry hosted on Azure supports the feature in the Messages API on six models: Claude Opus 5.5, 5 and 4.8; Claude Sonnet 5.6 and 5.5; and Claude Haiku 5.5. Foundry hosted on Anthropic covers those six and adds Claude Opus 5.6, Claude Fable 5.2, 5.1 and 5, and Claude Mythos 5.2, 5.1 and 5. A request for Claude Opus 5.6 is therefore covered on the Anthropic-hosted option but not on the Azure-hosted one.

**Fallback.** When the model is unsupported on your platform, migrate to a supported model or put the instruction in the top-level `system` field. Editing that field mid-session invalidates the prompt cache for everything that follows it.